To set up trace export for a podcast-transcription product, Marco signed in to Anthropic's `ant` CLI as an admin, passing `--profile`. Afterward his local test scripts, which name no profile, started running under the admin sign-in and not his everyday one.

This is how the active profile works. Signing in with `--profile` makes that profile the active profile. From then on, Anthropic SDK clients and `ant` commands that don't name a profile use it, unless `ANTHROPIC_API_KEY` is set. Marco's shell had no `ANTHROPIC_API_KEY`, so his scripts followed the switch.

He can undo it once he has added the OpenTelemetry destination, the setting that tells the Claude API where to send spans. He runs `ant profile activate` with the profile that was active before. The name is easy to find, because the sign-in prints the name of that earlier profile.